**One SDK call equals one HTTP request, doesn't it? I'm reasoning about duplicate plugin uploads.**

Not by default. The SDK and the `ant` CLI resend failed requests on their own, so a single call can send a Plugins API upload up to three times. Your code sees only the last response.

That affects how far you can trust the status. An earlier attempt might have stored the upload even when the final response is one that means nothing was stored. Two final responses call for a check: a `429`, and a `409` that has no `error_code`. In either case, find out whether the upload was stored before you send it again, because a duplicate version cannot be deleted on its own.